**Q: I'm new to bidding on grants. With the grant-rfp-writer skill, does Claude start by writing the narrative?**

No. The grant-rfp-writer skill, part of Anthropic's Small Business plugin in the GitHub repository anthropics/knowledge-work-plugins, includes a drafting reference that sets the opposite order: "Mechanics first, prose second." The first step is a compliance matrix, a checklist of what the solicitation (the funder's or agency's published request) requires, and it is built before any writing. The reasoning is blunt: a technically excellent grant or RFP (request for proposals) response that misses a required form scores zero. The narrative comes after the requirements have been captured.